**Erasing a memory store versus archiving it**

There are two ways to retire a Claude Managed Agents memory store (beta). Archiving leaves a read-only store that new sessions cannot attach. Erasing the store permanently, along with every memory and every historical version inside it, requires deletion. From the command line that is `ant beta:memory-stores delete`. TypeScript code calls `client.beta.memoryStores.delete()`, and Python code calls `client.beta.memory_stores.delete()`. The HTTP endpoint behind them is `DELETE /v1/memory_stores/{memory_store_id}`.